Broad matching rules mean broad access in the Claude Platform OAuth beta. If a JWT comes from your identity provider and fits your app's settings, `auth.claude.com` takes it as a client assertion that authenticates your app. You can tighten those settings so that fewer JWTs qualify. They are the claim conditions and the subject pattern, and a configured pattern is matched against your back end's subject in `sub`, a value such as `workload:prod:claude-integration-backend`.